**`tunnel-client` `v0.4.9`**

`tunnel-client` is the tunnel client image, one of the two images in the Claude Enterprise MCP tunnel stack next to the proxy image `tunnel-gateway`. Release 3.0.0 of the stack, published December 15, 2026, included it with this version and digest:

```text
Name:    tunnel-client
Version: v0.4.9
Digest:  sha256:c2c8d7e0b49f5cd892d76e9912d87a7c543d929425637d7d2fa7a57d1444f94b
```